A founder who still does her own selling has two lists to make before the quarter starts. One is of companies she has never dealt with that fit a certain sector and region. The other is of people at current customers who already seem interested.

Both lists fall under Prospecting, a feature of the Common Room plugin for Claude. It builds prospect lists by industry, size, location, or signal activity, with signals meaning data from product usage, engagement, and intent. The plugin's marketplace listing gives the feature two purposes: finding net-new companies, or surfacing warm contacts in existing accounts.

For her first list, the founder would look for net-new companies, and industry and location are the criteria that match her sector and region. For her second, she would use the feature to surface warm contacts in the accounts she already has.